**cold-start-interview and the `[UNTESTED]` flag**

The cold-start-interview skill, part of the product-legal plugin in Anthropic's claude-for-legal repository, builds a risk calibration table from seed reviews, which are the company's past launch review docs. It warns Claude not to mistake "we've never blocked this" for "this is fine," because sometimes a team has just never hit the issue. Such items are to carry this flag:

```
[UNTESTED — this issue hasn't come up in the seed reviews, calibration is a guess]
```